**Q: I'm new to vendor contracts. When I run /review-contract from Anthropic's legal plugin, what does it actually look at in the part that limits how much each side can owe?**

That part is the limitation of liability clause. The /review-contract skill tells Claude to check the cap amount, which may be a fixed dollar amount, a multiple of fees, or uncapped. Claude also checks whether the cap is mutual or applies differently to each party, whether it runs per-claim, per-year or in aggregate, and its carveouts, meaning the liabilities left uncapped. A second set of checks covers damages exclusions: whether consequential, indirect, special or punitive damages are excluded, whether that exclusion is mutual, and what is carved out of the consequential damages exclusion.